An IT administrator at a cinema group keeps an inventory of what each connected service can do. Before adding a new row for the scheduling link that venue managers want, she needs the exact names of the actions it makes available to Claude.

The early-access Planday integration for Claude provides 12 tools, the named operations that appear on its Claude marketplace listing:

```
approve_shift_swap
assign_shift
create_draft_shift
get_working_time_rule
list_absence_accounts
list_absence_policies
list_departments
list_employees
list_shifts
list_working_time_rules
profile
publish_draft_shifts
```

She can copy these twelve identifiers into her inventory as written. They belong to an integration that connects Claude directly to a user's Planday account for managing scheduling, shifts and team absences through natural conversation.